**Choosing a workspace that can have EFS on**

When you pick a Claude Platform workspace on which to enable Enterprise Frontier Safeguards (EFS) for your customers, or on which to disable Anthropic Human Review, one choice is ruled out from the start. If Anthropic has refused either change, look at which workspace you targeted. Both are rejected on the Default Workspace, and a different workspace has to be used in its place.